**Why a new Claude Code install contacts `downloads.claude.ai`**

A developer's machine may connect to `downloads.claude.ai` during its first interactive Claude Code terminal session, and to `github.com` if the first attempt doesn't succeed. The first is a catalog download and the second is a fallback clone. Both come straight from the machine even when the organization runs Claude apps gateway, which doesn't carry plugin marketplace fetches. The cause is Claude Code registering its official marketplace, `claude-plugins-official`.